A financial risk assessment can be divided among three agents, one each for credit, market and operational risk. A supervisor agent hands work to them, and every agent runs parallel analyses inside its own domain. Anthropic offers this arrangement as an illustrative example in its Building Effective AI Agents guide. The general structure, with delegation flowing from a supervisor to specialist agents and the specialists coordinating parallel workflows, is the hybrid pattern the guide calls "hierarchical systems with parallel processing."